### I disabled search, but the agent still has a web tool

**Asked:** I set `web_search` to disabled in Claude Managed Agents, figuring that covered the web. A colleague says I only did half the job. What did I miss?

**Answered:** Your colleague is right: the built-in toolset has two web tools. `web_search` searches the web for information, while `web_fetch` fetches content from a URL, and each has its own `configs` entry. To remove both from an agent in Claude Managed Agents (beta), list each with `enabled` set to `false`:

```json
{
  "type": "agent_toolset_20260401",
  "configs": [
    { "name": "web_fetch", "enabled": false },
    { "name": "web_search", "enabled": false }
  ]
}
```

The other six tools (`bash`, `read`, `write`, `edit`, `glob` and `grep`) remain enabled, since including the toolset enables its tools by default.